The test-user check verifies a managed Claude Desktop device for Claude for Government. Sign in as a test user who has a seat tier, the per-member assignment that an organization owner sees on the Users page, and send a message. Three results confirm the setup: Claude replies, the model picker lists the models available to that user, and any banner that an administrator set on the Config page of the Claude for Government web portal appears in the app.